**Finding out which members a Plugin is for**

Which members an organization-owned Plugin is meant for is expressed in the Claude API through the Plugin's installation settings. Reading them takes a `GET` request to `/v1/organizations/plugins/{plugin_id}/installation_settings`, which gives them back with the most recently created one leading. Anthropic's API reference calls this operation List Plugin Installation Settings, and it applies to Plugins the organization owns.